A department head at a community college was asked to write one sentence describing what "good with AI" should mean for her staff. Her drafts kept collapsing into "gets answers fast," which left out whether the work was done well or done responsibly.

She can borrow a definition from Claude Academy's course "AI Fluency: Framework & Foundations." The course uses the term AI Fluency for the ability to collaborate with AI systems in ways that are effective, efficient, ethical, and safe. All four qualities belong to the definition, so efficiency is only one part of it. To see what stands behind that sentence, she can take the course, which covers the four core competencies of AI Fluency: Delegation, Description, Discernment, and Diligence.